A literature-review assistant builds a citation graph in the background while Claude keeps calling a paper lookup tool. A researcher asks, "Are preprints included?" The app attaches the question to the next batch of lookup results, and no answer ever shows up.

Timing explains it. With async tools on the Claude API, Anthropic recommends adding a short text to the answer to a wait tool call, telling Claude to deal with the user's unanswered message. When Claude is calling other tools, no wait call exists to answer, so that text has nowhere to go. On models that support async tools, Claude's reply in this case often doesn't reach the application.

If the message can wait, as the preprint question can, the app should keep it queued. It sends the question once Claude calls only `wait` or ends its turn.